**The API told me it dropped Claude Fable 5.1 thinking during a Claude Fable 5 turn. Should I delete those blocks from my stored history to stay in sync?**

Keep them. The Claude API never edits your `messages` array; it only leaves unreadable thinking blocks out of that one call. If you keep the history intact, returning to Claude Fable 5.1 restores everything: it reads the blocks from before the switch, the older model's own block, and the ones minted after the return.

This was observed through four turns. A Claude Fable 5.1 block minted after the older model's turn was valid, and the chain of Claude Fable 5.1 blocks was unaffected by another model's turn in between. Sending that history to the older model dropped exactly the Claude Fable 5.1 blocks and kept its own.